**Q: Our firewall has rules for `/cma-onprem/` paths from when we installed self-hosted Claude Managed Agents 0.16.0. I heard the new release uses `/cma-server/`, so I plan to rename the rules. Fine?**

A rename would remove rules that are still in use. It's true that when you upgrade self-hosted Claude Managed Agents from 0.16.0 or earlier, the new release calls `/cma-server/` paths, and requests can fail if your proxy or firewall has no matching rules for them. The `/cma-onprem/` paths haven't gone away, though: old sandboxes use them, and so does the console on your server.

Duplicate the rules. For every `/cma-onprem/` rule, add an equivalent one for `/cma-server/`, and leave the originals in place so that both sets are active.